Suppose a structured output from Claude (a response following a JSON schema) should hold a list of three to five `FamousNumber` objects. The Anthropic Ruby SDK splits that declaration in two. The size limits, `min_items:` and `max_items:`, are keywords of `required` or `optional` and never belong on the array type. The element type is expressed with `Anthropic::ArrayOf[T]`.

```ruby
class FamousNumber < Anthropic::BaseModel
  required :value, Float
end

class Output < Anthropic::BaseModel
  required :numbers, Anthropic::ArrayOf[FamousNumber], min_items: 3, max_items: 5
end
```